**Q: Our compromised MCP tunnel in Claude Enterprise had a banner saying "This is a beta tunnel." I'd like to save time by reusing my Helm values or Compose folder for the replacement. OK?**

No. For a tunnel with that banner, the replacement uses new files, and the reason depends on how you deploy.

- **Helm:** Start from a new `values.yaml`. Chart 3 refuses the values and images of chart 2, the chart from the research preview.
- **Docker Compose:** Create a new directory. The `.env` file in the old one can hold the old token or key.

Updating and reusing Helm values or `.env` is an option only when the old tunnel's banner didn't say "This is a beta tunnel." In either case, set up the new tunnel with new tokens and a new certificate authority (CA).